# Interview question: "Can we uncap the session now and cap it again tonight?"

**Topic:** session budgets in Claude Managed Agents (beta, header `managed-agents-2026-04-01`). A budget is a hard ceiling, held in `max_list_cost`, on a session's cost at public list rates.

**Prompt.** A session is paused at `budget_reached` an hour before a demo. A colleague proposes this Python SDK call, with a plan to restore a cap afterward:

```python
unbudgeted_session = client.beta.sessions.update(session.id, budget=None)
```

What happens, and does the plan work?

**Strong answer.** The call does get the session moving. The work held by the budget resumes, `unbudgeted_session.budget` is `None`, and the `session.updated` event shows `budget` as `null`. The second half of the plan fails, because removal goes one way and a session that has lost its budget cannot be given another. If a ceiling is wanted tonight, the right move now is an update with a larger `max_list_cost`, which resumes the work and keeps a cap.

**Follow-up.** How would you recognize the same irreversible call in other codebases?

- Raw JSON: `"budget": null`
- CLI: `--budget null`
- TypeScript: `budget: null`
- Ruby: `budget: nil`
- C#: `Budget = null`
- Java: `.budget(Optional.empty())`
- Rust: `.budget(Nullable::Null)`
- Go: `Budget: param.NullStruct[anthropic.BetaManagedAgentsBudgetLimitParam]()`
- PHP: `requestOptions: ['extraBodyParams' => ['budget' => null]]`

**Bonus point.** A deployment behaves differently from a session: its budget can be cleared and set again later. A candidate who carries that rule over to sessions has confused the two resources.